**Managed and plugin servers load, but a user's own servers don't**

Suppose a Code session in Claude Desktop on 3P has the organization's MCP servers and those bundled in plugins, yet ignores a server that the user added with `claude mcp add`, in `~/.claude.json`, or in a project's `.mcp.json`. One configuration that produces this result is a `managedMcpServers` key holding one or more entries that aren't `policy-only`. The organization's servers remain available because Claude Desktop connects them itself and supplies them to the session.